# Worked example: moving a plugin server's policy to a policy-only entry in Claude Desktop on 3P

An administrator manages two marketplace plugins for Claude Desktop on 3P. Both declare a remote MCP server called `tickets` in `.mcp.json`, at different addresses. Permissions for `tickets` currently live in `orgPluginSettings`, where the server was added by name.

**Step 1: the new entry.** She adds a `managedMcpServers` entry with these two fields, plus a `toolPolicy`:

```json
"transport": "policy-only",
"name": "tickets"
```

The name must match `.mcp.json` exactly. The entry opens no connection, and from now on Claude Desktop ignores what `orgPluginSettings` says about `tickets`, so every value she wants has to be in the `toolPolicy`.

**Step 2: blocking a tool.** She sets one tool to `"blocked"` and another to `"ask"`. Both values apply to every plugin's server named `tickets`, so both plugins are affected. A regular `managedMcpServers` entry that matched the server by URL or name could have set these two values too.

**Step 3: allowing a tool.** A third tool gets `"allow"`. Because `"allow"` matches the name rather than the address, it covers a `tickets` server in every plugin from her marketplaces, including the second one. To limit which addresses plugin servers can use, she sets `allowedPluginMcpServers`.

**Step 4: rollout.** She makes the changes from the Enterprise Admin Console, and a user reports a prompt for the allowed tool. After a change to a tool's policy or the plugin server lists from the console or a bootstrap server, users can see the prompt again until the app restarts, even for a tool set to `"allow"`.